The social-content-engine skill, from Anthropic's small-business plugin, limits when Claude may write a "was X, now Y" price claim in a post. Two conditions must both hold: the Shopify field `compare_at_price` exists, and its value is genuinely higher than the current price. If the field is absent, or is not higher, the post makes no such claim. The current price itself is read fresh from `variants[].price`.